**A personal Claude account won't link in Slack**

Priya, a contract copywriter, joins a client's Slack workspace and tries to link her Claude account. She selects **Connect Claude account** and signs in, but the browser page refuses the connection and names an organization mismatch. A direct message from Claude follows, titled "This workspace is connected to a different Claude organization".

This is Claude Tag, which lets people work with `@Claude` in Slack, checking that the two sides match. A Slack workspace is paired with one Claude organization at a time, and Priya's account belongs to a different organization than the one her client's workspace is paired with. Claude refused the connection and left nothing connected. To get through, she has to connect a Claude account that belongs to the paired organization.